Among the options for keeping zero data retention after the Claude API answers "In order to access this model, your organization or workspace must have data retention enabled.", one is tied to a single model. It consists of finding out whether the organization can become eligible under legacy zero data retention, known as Legacy ZDR. This avoids enabling 30-day retention on a workspace, a setting that would cover the workspace's requests to every model. The model that this eligibility check applies to is Claude Opus 5.6.